**Reviewing a pull request that uses Claude's Files API in TypeScript. The author awaits the download and then awaits again on the next line. Isn't that second `await` redundant?**

No, both are needed. Awaiting `client.files.download(fileId)` in the Claude API TypeScript SDK resolves to a response object, which is not yet the file's bytes. Getting the bytes out is a separate asynchronous call, `response.arrayBuffer()`, and it must be awaited before the content is written or processed.

```typescript
const response = await client.files.download("file_011CNha8iCJcU1wXNR6q4V8w");
const content = Buffer.from(await response.arrayBuffer());
```

Here `client` is an `Anthropic` instance, `response` is the response object, and `content` is the `Buffer` holding the actual data. These `client.files` calls require SDK 0.119.0 or later and no beta header.